**The login service wants more than it receives**

A travel booking agent runs on a self-hosted Claude Managed Agents server that obtains short-lived tokens for a model gateway. The company's login service keeps refusing the server's token requests because it expects a client identifier and a scope.

With the `oauth_exchange` credential supplier, the server gets an assertion (a signed statement, usually a JWT) from a callback you build and trades it at your OAuth token endpoint. By default, that request carries only `grant_type` and the assertion. When the endpoint requires more, add `client_id`, `scope`, `params`, or `auth` to the `exchange` block under `inference.credentials`. The travel team needs `client_id` and `scope`.

Some endpoints ask for things that those four fields can't express. In that case, remove `exchange` altogether. The callback then obtains the access token on its own and returns it in the `assertion` field, and the server sends that value to the gateway.